**Export as code in the Claude Console**

**Export as code** downloads an agent from the Claude Console together with its own `claude-lock.json`, the lockfile that records resource IDs. Running `ant apply` (`ant` CLI 1.30.0 or later) on that download updates the resources you built in the Console. The lockfile is what makes this work, because the command manages only what's listed in it. It can't otherwise adopt resources made in the Console or with `ant beta:agents create`, and a file describing an existing agent produces a second agent.